When a producer at a small game studio presses a button in the team's Python release tool, the tool asks an ongoing Claude session for a rundown of unresolved bugs. In monitoring, that request floats alone with nothing marking it as part of the button press.

Giving the Anthropic Python SDK call a parent span solves this. A span is OpenTelemetry's record of one operation, and a tracer is the object that starts spans. Get a tracer, then place the call in a `with` block:

```python
from opentelemetry import trace

tracer = trace.get_tracer("my-service")

with tracer.start_as_current_span("summarize_issues"):
    client.beta.sessions.events.send(
        session.id,
        events=[{"type": "user.message", "content": [{"type": "text", "text": "Summarize the open issues"}]}],
    )
```

Session calls such as this one, which lives under the SDK's `client.beta` namespace, can be wrapped this way. The `summarize_issues` span then contains the SDK span, which contains the Claude API span.